A corrupted file and colliding shape IDs are two risks behind the prohibitions in the Pitch Agent's slide-editing guidance. Building a table from scratch in raw XML involves error-prone relationship management that will likely corrupt the presentation, and creating a shape for the first time that way can produce an ID collision. Both are ruled out, along with any task that the python-pptx library can handle. These bans on direct XML come from the pitch-deck skill's PowerPoint XML Reference in the anthropics/financial-services repository.